One unlisted host is enough to block a session in Claude Managed Agents (beta). Take an agent that declares two Model Context Protocol (MCP) servers, at `tickets.example.com` and `wiki.example.com`, and an environment with `limited` networking that lists only the first host. Creating the session returns a 400 error, since each declared server's host is checked at creation unless `allow_mcp_servers` is `true`. The list that `wiki.example.com` is missing from is `allowed_hosts`.